**Knowing how much credit remains during an alert**

How much is left, as a percentage, is reported to a Claude for government organization when the balance of its billing account (the pool that funds it) runs low, provided the organization is one that can see that balance on its Billing page. Credits that expired are not counted in the calculation. The percentage appears in both the spend-alert banner and the matching email.